**One code path for every tenant, except the pilot group**

A property-maintenance ticket sorter is being refactored so that each request authenticates with the landlord's own credential. The developer wants to delete the branch where the server signs in as itself. A few landlords from the pilot still depend on it.

The branch has to stay for them. With Linked billing, a beta part of Claude Platform OAuth that lets customers pay for Claude usage through their own Claude organization, those landlords approved nothing beyond the deprecated `org:billing_attribution` scope. That approval gives them no token, so only the operator service account, the identity that the app's back end authenticates as, can bill them. The `access_token` from their code exchange is no substitute.

Operator-only authentication must also remain on, since turning it off lets only customers' own access tokens bill.